A savings ceiling is the size assigned to each cost lever in a Claude API cost-optimization pass. Every lever that the spend profile makes applicable gets one before any code is edited, which lets the shortlist be put in order. The unit used for the ceiling follows the evidence: dollar ranges, percentages of the bill, or relative buckets. The reason for varying it is that an estimate and a measurement must not look alike in the report.